**We told Anthropic our organization doesn't process PHI when we requested Enterprise Frontier Safeguards. Plans changed. Could a negotiated BAA get HIPAA turned on for that same org?**

No. When your company confirms that an organization doesn't process protected health information (PHI) in order to get Enterprise Frontier Safeguards (EFS), Anthropic adds a record of that confirmation. An organization with that record can't turn on HIPAA readiness for the Claude API by either route: not through the Claude Console with the standard Business Associate Agreement (BAA), and not through a negotiated BAA with your account team. The Console also hides the **HIPAA compliance** card for that organization. Use a separate organization for the workloads that process PHI.